**API surface drift in the Zoom React Native Video SDK**

"Large API surface drift risk" is the label that the partner-built Zoom plugin's troubleshooting notes give to one hazard in the Zoom React Native Video SDK. Drift here means change across releases: the notes observe that the React Native reference includes many helpers, enums and types that evolve over releases. They recommend pinning versions and keeping app-level adapter boundaries around the helper and event APIs.